**Q: Setup bailed out on the certificate limit halfway through our Claude Enterprise MCP tunnel CA swap. My instinct is to go back to step one for a clean run. Good idea?**

Resist that instinct. When setup stops at the limit of two certificates during a certificate authority (CA) replacement, don't start the procedure again.

Make room on the tunnel first. If two clusters or first hosts each use one of the two CAs, remove one install; otherwise, revoke an unused certificate. Then resume at the **Run setup** step, and use the old CA fingerprint from your records, the one you noted when the replacement began.